**Claude Tag setting names in the C#, Go, Java and PHP SDKs**

The Claude Tag API (beta, Claude Enterprise only) configures Claude in Slack through six settings, and some SDKs spell them in their own way:

| API name | C# and Go | Java | PHP |
| --- | --- | --- | --- |
| `environment_id` | `EnvironmentID` | `environmentId` | `environmentID` |
| `guest_policy` | `GuestPolicy` | `guestPolicy` | `guestPolicy` |
| `reply_mode` | `ReplyMode` | `replyMode` | `replyMode` |

C# and Go also capitalize the three single-word settings: `enabled` is `Enabled`, `instructions` is `Instructions`, and `model` is `Model`.